Farida maintains a web app for an insurance brokerage, and the page now contains Zoom's phone interface in an embedded frame. Her page exchanges messages with that frame, and she needs to tell her code which origin is allowed.

The embedded interface is Zoom Phone Smart Embed, and the messages travel through postMessage, the browser mechanism that lets a page and an iframe communicate. The Zoom Phone environment variable reference in the Zoom plugin for Claude names `ZOOM_PHONE_SMART_EMBED_ORIGIN` for this. It sets the allowed postMessage origin and is marked as recommended.

Most Zoom Phone keys have to be looked up in Zoom Marketplace, but the reference gives this value directly:

```
ZOOM_PHONE_SMART_EMBED_ORIGIN=https://applications.zoom.us
```

Farida should not confuse it with `ZOOM_PHONE_SMART_EMBED_URL`, a separate and optional key that overrides the iframe URL. The origin variable concerns postMessage, and its value is `https://applications.zoom.us`.